**Q: Our message builder always opens with a `user` message. Does Claude's compaction summary have to be its own `assistant` message?**

No, there are two valid placements. In on-demand compaction (Claude API beta, header `compact-2026-09-04`), the `compaction` block is the signed summary that stands in for earlier messages, and it must be the first thing in `messages`. It can be an `assistant` message by itself, or it can be the first content block of the first message, whichever role that message has, `user` or `assistant`. Your builder can therefore put it at the top of its opening `user` message.

Whichever placement you pick, delete exactly the messages that were summarized. Any of them left ahead of the block cause a 400 error, `compaction_block_misplaced`.